An Owner at a pharmacy software company has spent an afternoon searching every settings page. One developer can't get Claude Code to pull in a web page, and another misses automated pull request checks.

The search won't succeed. Their Claude Enterprise organization has the unified HIPAA configuration, under which no setting turns on these features:

- Web fetch, including in cloud sessions
- Cowork in the cloud, and Dispatch
- Claude Tag, Claude Code Review, and Claude Security
- Self-hosted environments and MCP tunnels
- Computer use, the built-in browser, and "Skip all approvals" mode
- The new version of projects (beta), although classic projects in chat stay covered
- The plugin directory, Channels, and Claude Code usage analytics
- Sharing artifacts outside the organization, session export, and feedback

The configuration can't be undone, so the Owner should tell both developers to plan their work without web fetch and Claude Code Review.